`Thinking` on `MessageCreateParams` has two valid states in the Anthropic C# SDK when the model is Claude Opus 5.6, Claude Sonnet 5.6 or Claude Opus 5.5: omitted, or set to `ThinkingConfigAdaptive`. The two are equivalent, because thinking is always on for these models. `ThinkingConfigDisabled` returns a 400 at every effort level, and a thinking budget also returns a 400.

```csharp
var parameters = new MessageCreateParams
{
    Model = "claude-opus-5-6",
    MaxTokens = 16000,
    // Thinking omitted: thinking is still on
    Messages = [new UserMessageParam { Content = "Solve: 27 * 453" }],
};
```